Claude Academy enrollments became readable through the Admin API on December 21, 2026, for Claude Enterprise organizations. The endpoint reports which members took which Claude Academy courses and who completed them. Calls need an Enterprise Admin API key that has the `read:academy` scope. Organizations with HIPAA readiness enabled can't use the endpoint.